**Sending an already uploaded picture to Claude**

For image analysis or another visual task, a JPEG, PNG, GIF or WebP file can be uploaded once to the Claude Files API and then referenced by ID in Messages API requests, which works with all current Claude models. The ID goes inside a `source` object as `file_id`, and `source.type` is set to `file`. The content block that wraps this object in the user message is the `image` block:

```json
{"type": "image", "source": {"type": "file", "file_id": "file_011CPMxVD3fHLUhvTqtsQA5w"}}
```